**Do Claude API external keys belong to a Workspace? And can I point an existing config at a different KMS key once it's in use?**

An external key config (`BetaExternalKey`, created with the beta endpoint `POST /v1/organizations/external_keys`) is scoped to the organization, not to a Workspace. Workspaces attach to a config.

As for repointing it, the provider fields become effectively immutable as soon as any workspace references the config. Those fields hold the identity and auth coordinates of the key management service (KMS) provider. The reason is that data already encrypted under the config needs that config in order to be decrypted. Confirm that `provider_config` names the right key before a Workspace attaches, because from then on you should treat it as fixed.